Priya is writing an internal briefing on why her team's MCP gateway may no longer need to remember anything about a connection between requests. She has found one proposal about sessions and suspects it covers only half of the story.

She is right. SEP-2567, the Model Context Protocol proposal created on 2026-03-11, removes sessions and the `Mcp-Session-Id` header. Its companion, SEP-2575, removes the `initialize` handshake. Before that change, `initialize` settled the protocol version and each side's optional capabilities once per session. SEP-2575 instead carries version and capability information with every request. The two proposals together make MCP stateless at the protocol layer, so Priya's briefing should name both. Since SEP-2567 records the design as accepted, she should cite the current specification and its changelog for binding requirements.